**Some of my background matters for maybe one chat in five. My grant aims are useful when I'm writing, say, but not when I'm asking about something else. Where should that kind of thing go in Claude?**

Put it in folders. Claude can keep context that is relevant to some conversations but not all of them organized in folders of files, and pull it in only when it is relevant. Your grant aims could sit in a file that Claude reads when the task needs it.

Global instructions are a poorer match, since they are in every chat and take up room each time. The folder can be a connected third-party cloud drive, a folder on your computer, or a Claude project, but note that in a Claude project Claude can read all the files in every chat.